Keeping history unedited while reminding Claude Fable 5.1 to group independent tool calls takes three appends per tool round. In Python, the first is `messages.append({"role": "assistant", "content": response.content})`, which preserves thinking blocks. If `response.stop_reason != "tool_use"`, the loop ends there. If not, the second append is a user message containing nothing but tool results. The third is a new system entry with `"clear_at": "next_user_message"` that asks the model to request every independent item in one response. That entry is a turn-scoped system message, which needs the `mid-conversation-system-clear-at-2026-08-21` beta, and the whole pattern is the batching loop.